When Claude Code authenticates, the entitlements that come back for a Claude Enterprise account carry any model limits that an admin set in the claude.ai admin console. This happens whether or not an `availableModels` list exists in settings, because the two travel separately. At session creation the server enforces those limits independently. The limits delivered this way are called organization model restrictions, and they need Claude Code v2.1.187 or later.